**Logs show `budget_reached` on a Managed Agents session. Did the agent crash?**

That stop reason reports a spending cap at work. In Claude Managed Agents (beta), `budget_reached` means that the session was created with a `budget`, that its list cost (consumption priced at public list rates) reached `max_list_cost`, and that it paused and went idle. It stopped issuing new model requests at that point. The request that crossed the cap was allowed to complete, so the total may sit a fraction above the limit. If the stop came sooner than expected, check the units: `amount` is in US cents, so `"500"` allows $5. A budget attached at creation can later be changed or removed.